**`order` on List User Activity**

`order` is the sort direction, `asc` or `desc`, on the Claude API's List User Activity endpoint for Claude Enterprise organizations. It applies to `order_by`, or to the default sort field (`email_address`) when `order_by` is omitted. The default is `asc` for the endpoint's sort column and `desc` when `order_by` names a metric, which yields a top-N ranking. If the request also has `group_by[]`, sending `order_by`, or sending `order` without `order_by`, returns 400.

```http
GET /v1/organizations/analytics/users?order_by=web_search_count&order=asc
```